**Q: Our designers live in Figma and our social team makes everything in Canva. I'm assuming Anthropic's marketing plugin comes with both. Is that so?**

It does. The marketing plugin in Anthropic's GitHub repository anthropics/knowledge-work-plugins includes two MCP servers in its Design category: Canva and Figma. Adobe Creative Cloud is listed as another option for the same category. In the plugin files, Design is written as the placeholder `~~design`, meaning whatever design tool the user connects. The plugin's `CONNECTORS.md` says that any MCP server in a category works, so the two included servers are pre-configured choices and other design tools with an MCP server can fill the role.